`stop_reason` deserves a check before any JSON from Claude Sonnet 5.5 is accepted. The value below means the attempt failed, whether the JSON came through structured outputs (response text matching your schema) or was requested in the prompt and parsed from the text:

```json
{"stop_reason": "max_tokens"}
```

For a structured outputs response, retry the Claude API request even when the text happens to hold valid JSON.